**Is there an example of a company pointing a Claude Managed Agent at a customer's codebase securely? What does the agent do there?**

Milana is one. It uses environment variables in Claude Managed Agents vaults, which securely store credentials for agents, to connect its AI product engineer to a customer's codebase. There the agent finds and fixes bugs automatically, and large-scale data analysis runs faster than it did before. Milana calls environment variables in vaults "the key unlock," saying that they let its agent invoke private APIs through a CLI without exposing credentials. Anthropic announced the vault feature as a public beta on the Claude Platform.